More than 1,500 experts in AI, data, analytics, architecture, and engineering belong to the digital teams at Bain & Company, where they work alongside the firm's industry and capability practices. Clients receive Bain's experience across industries in business transformation and AI deployment together with Claude models. That combination is the offer of the partnership that Bain and Anthropic announced on August 25, 2026.